Streaming and thinking-display changes on the Claude API have one primary metric: the time until the user first sees anything. Two other timings are tracked next to it, time to first text and time to finish, since a display setting can make the answer itself arrive later. Thinking display here means the `display` field on the thinking configuration, which decides what streams while the model thinks. These changes are not exempt from quality checks, and the eval is run for them as for any other latency lever.